The "checklist with progress" is one of the HTML components defined in `small-business/shared/artifact-style.md`, the shared style file of the small-business plugin in Anthropic's knowledge-work-plugins repository. It is meant for a close process or an onboarding step list. Above the items sits a progress count, such as "3 of 9 done" in the sample markup. The style file requires that count to be derived from the items themselves and never typed by hand, so that it can't drift out of sync with the list.